**A non-interactive run ends before a claude.ai skill arrives**

Claude Code downloads claude.ai account skills in the background, so a brief non-interactive run may complete while a newly added skill is still missing. A later session then downloads that skill. On a machine that has never synced the account's skills, the run can be made to hold its answer to the prompt until the skill list is in. The switch for this is the environment variable `CLAUDE_CODE_SYNC_SKILLS`, given the value `1`:

```bash
export CLAUDE_CODE_SYNC_SKILLS=1
```